`FDA-Clinical-Protocol-Template.md` is the NIH/FDA clinical trial protocol template kept in the `assets` folder of the clinical-trial-protocol skill in Anthropic's `anthropics/healthcare` GitHub repository. Its body opens with an unnumbered Statement of Compliance, and 11 numbered sections follow. In order they are Protocol Summary, Introduction, Objectives and Endpoints, Study Design, Study Population, Study Intervention, Study Intervention Discontinuation and Participant Discontinuation/Withdrawal, Study Assessments and Procedures, Statistical Considerations, Supporting Documentation and Operational Considerations, and References.